**I came back to my laptop and Claude Code told me my Remote Control sessions ended while it was offline. I had changes I hadn't committed yet and I'm a bit worried. What now?**

Look directly beneath the message first. Claude Code may list kept worktrees there, and when it does, those are where you pick up any uncommitted work. It doesn't always show such a list, so this step applies only when one appears.

The old sessions themselves can't be resumed, because the server cleaned up the Remote Control environment your machine was serving. To carry on, start a fresh environment:

```bash
claude remote-control
```